Noor's C# app sends scanned floor plans to Claude for an architecture studio. Now and then a very wide scan is rejected, and users only see "something went wrong". She would rather tell them to shrink the picture.

The Anthropic C# SDK added the `image_dimensions_too_large` error code in version 13.12.0 (2026-11-20). On that version or later, Noor can look for it in the `ErrorCode` property of `AnthropicServiceException`, available since 13.5.0 (2026-11-04), and show a resize hint.

If she upgrades to 13.15.0 (2026-11-30), the studio's admin scripts benefit too. That release added the `api_key_requester_unconfirmed` error code to the Admin API, the `user_profile_cleared` error code to workspace updates, and error codes for cost report size limits.